**When a build prints both progress lines and errors**

A build command often writes normal output to stdout and error messages to stderr. An application that ran the command on Claude's behalf returns both streams together in one `tool_result` block. Having received it, Claude has two ways forward: request another command in the same shell session, or reply with text. That exchange, from Claude's `command` to the application's result, counts as one round trip, and every call to the Claude API bash tool (`bash_20250124`) follows it.